**Q: How do I tell from the Compliance API that Claude for Intune got blocked?**

Check the `managed_mobile_apps_enabled` entry in the `updates` array of a `ClaudeOrganizationSettingsUpdated` activity from `GET /v1/compliance/activities`. It reflects the part of the organization's "Mobile app restriction" setting that governs Claude for Intune.

Only `current_value: false` means that Claude for Intune is blocked, which corresponds to the option "Block all mobile apps". True and null both mean that the setting doesn't block it, as under "No restriction" and "Block unmanaged apps". Treat a null `previous_value` like true: the value had never been saved, and the effect is identical. In code, test for `false` explicitly, because a check that lumps null in with false would report a block that doesn't exist.